**Q: Outline of the Claude Enterprise deployment course on Claude Academy?**

"Deploying Claude Enterprise with confidence: The five decisions that shape your rollout" has seven parts, which run in this order:

1. The plan
2. Structure & Identity
3. Access
4. Governance
5. Spend
6. Visibility
7. Your rollout

The plan opens the course and Your rollout is the last part. Between them sit Structure & Identity, Access, Governance, Spend and Visibility. If you are looking for a specific topic in this Claude Academy course, note that Access comes before Governance, and Spend comes before Visibility.